Keep sensitive content away from a workspace that has just been switched to Enterprise Frontier Safeguards (EFS), and send it test requests only. On Claude Models on Google Cloud (Anthropic managed), this beta feature has a period before your bucket selection takes effect, and the restriction lasts for that whole period. The rule holds for organizations with a Legacy Zero Data Retention (ZDR) arrangement too. The reason is the destination of the workspace's Sealed Safety Data, which during that period might be Anthropic-managed storage instead of your own bucket.